**Q: I call Claude through the OpenAI SDK and see `finish_reason` set to `length`. That always means I ran out of tokens, doesn't it?**

Not always. Under Claude Platform's OpenAI SDK compatibility, `finish_reason` is `length` at the token limit, and it's also `length` when the response stopped with `schema_enforcement_failed`. The latter is the stop reason that models later than Claude 5.5 can return when a structured outputs response doesn't match your schema.

Because both cases share a value, `finish_reason` alone can't tell you which one happened. Code that searches that field for the string `schema_enforcement_failed` won't find it. In either case the output might not match your schema, so don't parse a `length` response as complete JSON.